Signature first, provenance second, and a stop at the first failure: this is how each artifact of a Claude Enterprise MCP tunnel release (chart, gateway image, client image) is tested. The expected signing identity and OIDC issuer are set once and reused through `"$@"`. Fill in the three digests, then run the script with cosign 3 or later, which supplies `cosign verify` and `cosign verify-attestation`.

```bash
(
  set -- \
    --certificate-identity-regexp '^https://github\.com/anthropics/(mcp-gateway|tunnel)/\.github/workflows/publish\.yml@refs/heads/main$' \
    --certificate-oidc-issuer https://token.actions.githubusercontent.com
  for REF in \
    us-docker.pkg.dev/anthropic-public-registry/charts/tunnel@<chart-digest> \
    us-docker.pkg.dev/anthropic-public-registry/images/tunnel-gateway@<gateway-digest> \
    us-docker.pkg.dev/anthropic-public-registry/images/tunnel-client@<client-digest>
  do
    cosign verify "$@" "$REF" > /dev/null &&
      cosign verify-attestation --type slsaprovenance1 "$@" "$REF" > /dev/null &&
      echo "Verified $REF" || exit 1
  done
)
```